Attaching a customer-managed encryption key (CMEK) to a workspace is a one-way action on Claude Platform. After a key such as an AWS KMS key is attached, it can't be removed from that workspace, and it can't be replaced with another key. In the Claude Console, the action ends with a checkbox confirming that the CMEK documentation was read and a click on **Confirm**.